`tools` (`Tools` in C# and Go) is the second field to update when an MCP connector server gets a new name for Claude Opus 5.6. The first is `mcp_servers`, written `mcpServers` in Java and PHP, `McpServers` in C# and `MCPServers` in Go. Renaming the server in both fields fixes a rejected name in new conversations. To find out whether a name is rejected at all, send a test request to Claude Opus 5.6; if it fails, the 400 error lists the naming rules.